**The Unreal Engine skill in the Zoom plugin**

Anthropic's knowledge-work-plugins repository on GitHub contains a partner-built Zoom plugin, a Claude plugin for planning, building and debugging Zoom integrations. One of its skills, `zoom-meeting-sdk-unreal`, is devoted to the Zoom Meeting SDK for Unreal Engine. It is written for Unreal projects that embed Zoom meetings by way of C++ and Blueprint wrappers, and its scope includes the concerns that come up in mapping the wrapper to the SDK.

The skill is defined in `partner-built/zoom-plugin/skills/meeting-sdk/unreal/SKILL.md`. The metadata block at the top of that file names the skill, sets it as not user-invocable and lists five trigger phrases:

```yaml
---
name: zoom-meeting-sdk-unreal
description: |
  Zoom Meeting SDK for Unreal Engine wrapper integrations. Use when building Unreal projects that
  embed Zoom meetings with C++ and Blueprint wrappers, including wrapper-to-SDK mapping concerns.
user-invocable: false
triggers:
  - "meeting sdk unreal"
  - "zoom unreal sdk"
  - "unreal zoom wrapper"
  - "blueprint zoom sdk"
  - "unreal meeting integration"
---
```

Below the metadata, the file works mainly as an index. Under the heading "Start Here" it numbers nine documents. The first is `unreal.md`. Two concept documents follow, one on the lifecycle workflow and one on the architecture. Next come an example of the join/start pattern and a set of high-level scenarios. Three reference documents then cover the Unreal reference map, environment variables, and versioning and compatibility. The ninth and last document deals with common troubleshooting issues.